The Constant Contact app for Claude requires a Constant Contact account at the sending stage. Its marketplace listing explains that a user who is ready to send either connects an account or creates one. With the account in place, the user imports the email made in the app and reaches their audience.